To group similar practice sentences in a language-learning app, a developer prompts Claude to "write a list of numbers that represents this sentence" and compares the lists. What the app really needs is text embeddings, which are numerical representations of text that let you measure semantic similarity.

Anthropic does not offer its own embedding model, so Claude Platform has none to call, and the vectors have to come from a third-party provider. The example provider in Anthropic's documentation is Voyage AI by MongoDB, which has a wide variety of models and capabilities. With its `voyageai` Python package and `VOYAGE_API_KEY` set, the call is:

```python
import voyageai

vo = voyageai.Client()
texts = ["I missed the train.", "The train left without me."]
result = vo.embed(texts, model="voyage-4", input_type="document")
```

Voyage AI is one option. Anthropic advises assessing a variety of embeddings vendors to find the best fit for the specific use case.